The go-ahead arrived this morning: Anthropic's account team confirmed that a survey-analysis vendor can mark one of its customers, a polling agency, for Enterprise Frontier Safeguards (EFS). The agency was first marked when the vendor had only the zero data retention (ZDR) terms on Claude Platform, and the engineer on call needs the order of operations.

With the organization set up, the EFS terms included, and the confirmation in hand, the sequence is:

1. Move the agency's ZDR requests to 30-day retention, or pause them.
2. Remove the mark.
3. Mark the agency again.
4. Check its status.

These steps end the agency's zero data retention. The traffic switch comes last: the engineer waits until Anthropic approves the agency's user profile, and only then moves its requests to a workspace with EFS on.